Working from a laptop on a train, a freelancer is building a tool that rewrites knitting patterns for left-handed knitters. She only wants to watch a record of each Claude call appear in her terminal while she tests.

OpenTelemetry tracing in the Anthropic Python SDK can print every span, the record of one operation, straight to the console. The piece that does it is `SimpleSpanProcessor(ConsoleSpanExporter())`, added to the tracer provider with `provider.add_span_processor(...)`:

```python
from anthropic import Anthropic
from opentelemetry import trace
from opentelemetry.sdk.trace import TracerProvider
from opentelemetry.sdk.trace.export import ConsoleSpanExporter, SimpleSpanProcessor

provider = TracerProvider()
provider.add_span_processor(SimpleSpanProcessor(ConsoleSpanExporter()))
trace.set_tracer_provider(provider)

client = Anthropic()
```

`ConsoleSpanExporter` is passed into `SimpleSpanProcessor`, and the processor is attached to the provider. The provider must be registered with `trace.set_tracer_provider(provider)` before the first call she wants traced, which is why these lines come before any pattern is sent through `client`.